The Claude Code ROI report generation prompt, from the claude-code-monitoring-guide repository, asks Claude for a comprehensive productivity report with seven numbered parts:

1. Executive summary with velocity improvements
2. Usage patterns and engagement metrics
3. Linear issue completion metrics, using actual Linear data
4. Cost analysis with visualizations
5. Actionable insights based on tool usage patterns
6. Productivity comparison, before and after Claude Code
7. Recommendations for optimization